**Slow responses on the first case**

One eval case, run alone, takes much longer than the baseline's cases did or returns errors that the baseline did not show. For a developer hill-climbing a Claude-powered app (changing it, then re-running a fixed eval), that result means hold the round and do not launch the remaining cases. Running a single case for this purpose is expected whenever the coming pass is unattended or expensive. The check is called a canary.